# Design note: tracing for a Ruby issue-digest service that calls the Claude API

**Context.** The service summarizes issue threads with the Claude API. Most calls use the Anthropic Ruby SDK. A warm-up task makes calls that nobody needs to see in traces, and one older module sends raw HTTP requests. The goal is OpenTelemetry traces in which Claude API spans (a span records one operation) sit beneath the service's own spans.

**Startup order.** The `OpenTelemetry::SDK.configure do |config| ... end` block, which registers the tracer provider that spans are created through, runs at boot. The provider must be registered before the first call that should be traced. A bare `Anthropic::Client.new` can be created after that point. We chose to name the provider explicitly through the client's `open_telemetry:` option, a hash with keys such as `tracer_provider:` and `traces:`.

**Two clients.** The warm-up task gets a client built with `open_telemetry: false`, which disables tracing for that client.

```ruby
client = Anthropic::Client.new(open_telemetry: {tracer_provider: OpenTelemetry.tracer_provider})
quiet_client = Anthropic::Client.new(open_telemetry: false)
```

**SDK path.** Each digest runs within a span opened by the service's own tracer, and the SDK call happens inside the block. The service span then contains the SDK span, and the SDK span contains the API span.

```ruby
tracer.in_span("summarize_issues") do
  client.messages.create(
    model: "claude-opus-5-6",
    max_tokens: 1024,
    messages: [{role: "user", content: "Summarize these issues."}]
  )
end
```

**Raw HTTP path.** The older module has no SDK in the call, so it links the API span to our trace itself. Before sending, it injects the active span's trace context, the information identifying the current trace and span, into the `headers` of the outgoing request.

```ruby
OpenTelemetry::Trace::Propagation::TraceContext.text_map_propagator.inject(headers)
```